Saving a skill while browsing and running it later from another surface is possible when Claude's browser panel runs as a Claude Cowork session. Connectors, plugins, and skills act there just as they do in desktop Cowork. Recorded workflows do not carry over; only the classic side panel offers them. These rules describe the Claude in Chrome side panel, whose Cowork form is available on Ultra, Team, and Max, on Pro as the rollout progresses, and on Enterprise once an admin turns it on.